# Server-side classifier review in Claude Code

Auto mode is the Claude Code permission mode in which a classifier model judges actions before they run. The judgment can be obtained in two ways. Claude Code can send classifier requests of its own, or it can ask the server to check the actions as part of the model requests that the session already makes. The second arrangement is called server-side classifier review, and it replaces the separate requests. Wherever the server reviews actions, its verdicts settle whether they run.

Whether a session asks depends on its connection and version. On a direct connection to the Anthropic API, the feature arrives as Anthropic rolls it out. Interactive terminal sessions there need v2.1.271 or later on Pro, Max, Ultra, and Team plans, while Enterprise plans and Claude API accounts need v2.1.278 or later. Version v2.1.278 is also the minimum for `-p` runs and the VS Code extension, and Agent SDK and desktop app sessions start asking at v2.1.281.

Cloud sessions in an Anthropic-hosted environment follow a different rule. They ask on every plan when launched from the web, from the mobile app, or from the desktop app with **Cloud** selected. For sessions that a cloud scheduled task starts, asking the server is subject to Anthropic's rollout.

Asking does not guarantee a review. A response may complete without any review results, or the server may reply that it doesn't review the session. Most often an LLM gateway or proxy has dropped the request for review or the results, or the platform, region, or credential has no server-side checks yet. Claude Code can then fall back to its own classifier requests, and some accounts are billed for those.